**Q: I have six MCP servers connected to Claude Code and one of them is triggering an invalid tool schema error. How do I work out which one, short of guessing?**

The error, such as `tools.N.custom.input_schema: JSON schema is invalid`, identifies the tool only by its position in the request's tool list, so it won't tell you the server directly.

On Claude Code v2.1.216 or later, start with the logs. Check each MCP server's log for a line that names a tool whose input schema would be rejected. If none of the logs names one, disable the servers one at a time to isolate the one that causes the error.

Once you know which server declares the invalid schema, remove it or leave it disabled to clear the error.